The permission setting in Claude's message box affects how often Claude asks before running code in a Claude Science analysis. Claude Science is the set of plugins and interactive viewers for analyzing data in a chat. If Claude asks before it runs code, the user checks the code and approves it. Changing the permission setting from **Manual** to **Auto** makes Claude ask less often.